Two teams at an events company each wrote a skill for the same assistant, and Lucía notices that their short summaries sound nearly alike. One is so general that it could mean almost anything. Meanwhile, her colleague in ticketing wants to write a new skill and has only a blank page.

One command in Anthropic's single-agent-loop-kit covers both needs. Step 5, Upkeep, lists it among the habits that keep the skill library healthy when many teams add to a single agent:

```
/skill-creator
```

The command drafts new skills, which gives the ticketing colleague a starting point. It also audits existing skills for descriptions that are vague or overlap, which are exactly the two problems that Lucía spotted in the summaries.